Sometimes one Claude API call needs a different API key from the one its client holds. With SDKs on API version `2026-10-21`, a Go program passes `option.WithAPIKey(otherKey)` with that call. Python, TypeScript, PHP and Ruby programs write the bearer value themselves: `extra_headers={"Authorization": f"Bearer {other_key}"}` in Python, ``headers: { Authorization: `Bearer ${otherKey}` }`` in the TypeScript request options, `"Bearer {$otherKey}"` in PHP's `extraHeaders`, and `"Bearer #{other_key}"` in Ruby's `extra_headers`. In those four languages the header to set is `Authorization`, not `X-Api-Key`.